**Can I rebuild Claude's thinking block from the streamed chunks for the next turn?**

*I've used the Claude API for a while. With summarized thinking in the Python SDK, my plan is to concatenate the `thinking_delta` and `text_delta` content and send that back as the assistant message.*

Use the SDK's helper for building the final message instead. A thinking block, the part of the response holding the summary of Claude's reasoning, also has a signature, and in a stream that signature comes last. Code that gathers only `delta.thinking` and `delta.text` never captures it. When you intend to continue the conversation, let the helper assemble the final message so the signature is retained. Your delta handling can stay as it is for displaying the summary and the answer live.